**Spotting an SSH key that the bootstrap response omits**

To learn whether a bootstrap server is leaving out an SSH client key that a Windows device has in its registry, an administrator can read Claude Desktop's log. The keys concerned are `sshTransport` and `sshClientPath`. From version 4.29.0 onward, Claude Desktop records such a mismatch along with the key's name. The file to open is `ssh.log` in the logs directory, and the text to search for is `the device profile sets`.